**A colleague fixed failing session refreshes on his Okta-backed Claude apps gateway with one config key. We use PingFederate. Same fix?**

No. His key is `oidc.scope_on_refresh: true`, available in Claude apps gateway v2.1.260 or later. It makes the refresh request ask for the `openid` scope again, and some identity providers, such as Okta, return an id_token on refresh only when asked.

That key doesn't change PingFederate's behavior. There, enable **Return ID Token On Refresh Grant** under **Applications > OAuth > OpenID Connect Policy Management**.

While refreshes are failing, raising `session.ttl_hours` works as a stopgap. It carries a deprovisioning tradeoff, so weigh that before changing the value.